Purchasing agents at a restaurant supply wholesaler compare vendor sites with Claude in their browser. A developer counting that activity looks for one label in one list and reports the number as the total.

The number may be low, because the Compliance API can hold a Claude in Chrome conversation as a local session, a remote session, or a chat. The `product_surface` value `claude_in_chrome` marks just one group: local sessions from the classic side panel and scheduled shortcuts, running on the user's machine and returned by `/v1/compliance/apps/sessions/local`. That coverage is in beta.

A fuller count also has to consider the remote session endpoints, `/v1/compliance/apps/sessions/remote`, and the chat endpoints, which use the same Compliance Access Key. The session endpoints are limited to Claude Enterprise organizations.